**`SearchResultBlockParam` fields?**

*C#, Claude API. Which ones do I fill in, and where does the block live?*

Four properties describe a search result: `Source` says where it came from (a URL string in the example), `Title` names it, `Content` is a list of text items, and `Citations` configures citing. The block sits in the user message's `List<ContentBlockParam>` beside your other content:

```csharp
new UserMessageParam
{
    Content = new List<ContentBlockParam>
    {
        new SearchResultBlockParam
        {
            Source = "https://docs.example.com/api",
            Title = "API Reference",
            Content = [new() { Text = "Rate limit: 1000 requests per hour." }],
            Citations = new() { Enabled = true },
        },
        new TextBlockParam { Text = "How many requests may I make?" },
    },
},
```

Note the two different `Content` properties. The search result's accepts `[...]`, while a bare `[...]` on the message's is error CS9174.